The pitch-deck skill, part of the Pitch Agent plugin in Anthropic's anthropics/financial-services GitHub repository, populates investment banking PowerPoint pitch deck templates with data from source files such as Excel and CSV. For slide footnotes it prescribes a two-line format: a Sources line that lists each cited source with its year, then a Notes line of numbered notes separated by semicolons.

```
Sources: [Source 1] (Year), [Source 2] (Year).
Notes: (1) [First note]; (2) [Second note].
```